An administrator who wants to ship updated files for an existing organization-owned Plugin uploads them as a new version of that Plugin. The request goes to a path built from the Plugin's `plugin_`-prefixed ID followed by `/versions`:

```bash
curl https://api.anthropic.com/v1/organizations/plugins/$PLUGIN_ID/versions \
    -H 'Content-Type: multipart/form-data' \
    -H 'anthropic-version: 2026-10-21' \
    -H "Authorization: Bearer $ANTHROPIC_API_KEY" \
    -F 'files[]=@/path/to/file'
```

This POST call is Create Plugin Version, part of the Claude Plugins API, and `$PLUGIN_ID` fills its `plugin_id` path parameter. It works for Claude Enterprise organizations without HIPAA readiness enabled and is unavailable to Claude Console organizations.